**A conversation about switching a key off for the weekend**

Two engineers share a workspace on Claude Platform on AWS. It's encrypted with a customer-managed key (CMEK), a key their organization holds in its own key management service and Anthropic uses to encrypt their data.

**Mara:** I want to disable the key on Friday and enable it on Monday. Does that freeze the workspace?

**Theo:** No. Retention periods keep counting down while the key is revoked or disabled. Turning it off doesn't stop the clock.

**Mara:** At least requests stop the moment I disable it?

**Theo:** Not necessarily. Since our key has taken effect, requests can keep succeeding for up to an hour, and after that, requests to the workspace fail. You'd see the same hour of delay if our key management service became unreachable, which is the other way a workspace loses the use of its key.

**Mara:** Our Saturday jobs would fail, then. Do they run again on Monday?

**Theo:** Anthropic doesn't retry them. Re-enabling the key, or restoring Anthropic's access to it, is the fix for the workspace, but requests that failed in between stay failed. We'd have to resend them.

**Mara:** I can manage encryption keys, so the notification comes to me.

**Theo:** On Claude Platform that's the usual case. We're on Claude Platform on AWS, where Anthropic usually emails the person who completed the organization's setup instead. Claude Models on Google Cloud (Anthropic managed) works that way too. For us that person is Priya, so warn her first.

**Mara:** Then I'll move the Saturday jobs before I touch the key.